**Q: A teammate mentioned "turn-scoped system messages" in a review. What does the term mean?**

In the Claude Messages API, it is a mid-conversation system message with a one-turn lifetime. A mid-conversation system message is an entry with `role: "system"` placed inside the `messages` array rather than in the top-level `system` field. An ordinary one is delivered to the model on every request that includes it. A turn-scoped one reaches the model for one turn and afterward remains in the conversation history at no token cost.

You make a message turn-scoped by setting `"clear_at": "next_user_message"` on it. The feature is in beta and needs the `mid-conversation-system-clear-at-2026-08-21` beta header. Keep resending the message verbatim after it stops rendering, because it is still part of the history.